**What a refused heartbeat reveals about the lease (Claude API, beta Environments)**

A heartbeat that the server refuses never extends a work item's lease, and for that reason the `lease_extended` flag reported with the refusal is false every time. That flag sits within `current_state`, a `BetaWorkLeaseState` value giving the server's own view of the lease. Next to `current_state` is `error_code`, set to `"heartbeat_precondition_failed"`. Together these two fields form the Claude API's `BetaHeartbeatPreconditionFailedErrorDetails` object.